Imagine a fallback path that retries a failed Claude Sonnet 5.5 call on Claude Haiku 5.5 and copies the `thinking` field across. The retry gets a 400 from the Claude API reading `"thinking.type.between_tools" is not supported for this model.` The fallback has to substitute a type its model accepts, which for turning thinking off on Claude Haiku 5.5 is `{"type": "disabled"}` at `high` effort or lower. The copied value, `"between_tools"`, is exclusive to Claude Sonnet 5.5.